An event-planning assistant on Claude Opus 4.8 has a forecast tool for premium users. People sometimes upgrade during a chat, so the developer wants the tool present in the request from turn one yet out of Claude's view until the upgrade.

Setting `"defer_loading": True` on the tool does this with mid-conversation tool changes, a Claude API beta (header `inline-tools-2026-09-15` or `mid-conversation-tool-changes-2026-07-01`). The flag sits alongside `name`, `description` and `input_schema`, as in this Python list:

```python
tools = [
    {"name": "get_weather", "description": "Get weather",
     "input_schema": {"type": "object", "properties": {"city": {"type": "string"}}}},
    {"name": "get_forecast", "description": "Get 5-day forecast",
     "input_schema": {"type": "object", "properties": {"city": {"type": "string"}}},
     "defer_loading": True},
]
```

The deferred `get_forecast` is known to the request but is not loaded into the model's context until a `tool_addition` block surfaces it. On upgrade, the app appends this to `messages[]`:

```python
{"role": "system", "content": [
    {"type": "tool_addition", "tool": {"type": "tool_reference", "name": "get_forecast"}},
]}
```